**Reviewing a pull request that swaps `computer_20251124` for `computer_toolset_20260801` and changes nothing else. Safe to approve?**

Hold the approval until the change has been checked against the migration steps. Claude Platform has dedicated steps for moving the Computer Use tool from `computer_20251124` to `computer_toolset_20260801`, and the newer setup has several parts of its own: configs, member tools (the individual tools that belong to the toolset), batch actions, and a `toolset_name` on results. A one-line rename doesn't show that any of these were considered. Ask the author to walk through each part, including how the code that deals with results treats `toolset_name`. Have them confirm API support for `computer_toolset_20260801` as well.